Getting debug output from a Zoom Windows Meeting SDK application is one of the fallbacks for a problem that has not been solved, and it comes right after checking the SDK logs. The method, according to the troubleshooting checklist in the partner-built Zoom plugin (GitHub repository anthropics/knowledge-work-plugins), is to put print statements in all of the application's callbacks. The checklist names `std::cout` as the thing to add to each one.